**How to prepare a Sign in with Claude app for launch**

These steps apply to an OAuth app for Sign in with Claude, a Beta Service managed in the Claude Console.

1. **Find your publishing route.** An app that also offers Linked billing is tested and published the Linked billing way, although the sign-in rules still bind it. An organization whose default workspace is in the EU has to go through Anthropic support, because the Console can send neither the app nor a change to it for review.
2. **Enter testers carefully.** While the app is in testing, only accounts under **Test users** can sign in. Type each Claude account's email address exactly; upper and lower case are interchangeable, but `name+test@example.com` won't admit the owner of `name@example.com`.
3. **Work out which domain to prove.** Take the homepage's hostname and strip a leading `www.`. For `https://www.example.com`, you prove `example.com`. Add the TXT record from **Prove your domain** early, since DNS changes can take up to 48 hours.
4. **Register every redirect URI before publishing.** These are the addresses that the browser returns to after sign-in. At publication only the homepage's domain needs proof, so a URI hosted by an authentication vendor is acceptable as it stands. After launch the rule tightens: a non-local URI added outside the proven domain of the homepage or of a registered URI starts a review, and both that URI and the homepage must be on proven domains.
5. **Submit.** On the standard route, save all tabs and click **Submit for review** from the default workspace.